**Q: Before comparing Claude models, what should I pin down about my app? Response time matters a lot to us.**

Pin down three things:

- **Capabilities:** the features and capabilities your application needs.
- **Speed:** how quickly the model has to respond inside your application.
- **Cost:** your budget, covering development as well as production usage.

Since response time is your concern, look at fast mode, which delivers up to 2.5x higher output speed. It comes with two conditions: it carries premium pricing, and it works only on supported models. The 2.5x figure is a ceiling rather than a guarantee. Because of the premium, weigh fast mode against your cost criterion, and confirm that the model you're considering is a supported one.